The developer of a text-adventure game wants Claude to voice a shopkeeper. Her engine already tracks the dialogue, decides which earlier lines the character remembers, and executes actions such as handing over an item. She wants no framework taking over those decisions.

The Messages API on Claude Platform fits because it is direct access to Claude models, best for single-turn responses and low-level control. Three responsibilities stay with the developer. She manages the conversation history, so her engine chooses which lines go into each request. She writes the tool loop, the code that runs a tool when Claude asks for one and returns the result. She also brings her own sandbox if anything needs an isolated place to run. Claude Managed Agents, the other way to build, runs the loop, tools and sandbox itself and is aimed at complex, long-running agents.